The timing of raw screen-share subscriptions depends on three share statuses in the Zoom plugin's example for the Zoom Video SDK. A share that starts (`ZoomVideoSDKShareStatus_Start`) or resumes (`ZoomVideoSDKShareStatus_Resume`) leads to `SubscribeToShareRawData(pShareAction)`, which attaches to the share pipe. A share that ends (`ZoomVideoSDKShareStatus_Stop`) leads to `UnsubscribeFromShareRawData(pShareAction)`. The status is read from the share action, the object representing one share stream:

```cpp
ZoomVideoSDKShareStatus status = pShareAction->getShareStatus();
```

That line and the branching after it live in the delegate's `onUserShareStatusChanged` override.